**Sending a Claude Code audit trail beyond the debug log**

A policy mod, the plugin an organization deploys to record what happens in Claude Code, can write audit entries with `$.ui.log` and `{ to: 'debug' }`, which puts them in the debug log. When the records should go to another destination, the same two hooks stay in charge: `tool.call` for tool use and `fs.write` for files that other mods write. From inside each of them, the mod's JavaScript delivers the entry by calling `$.http.fetch`.